**Experienced with caching, less so with thinking. Why does clearing a single thinking block hurt my cache so much in a tool-heavy Claude agent?**

The cause is where the blocks are. Interleaved thinking lets Claude reason after each tool result instead of only once at the start of its turn, so more thinking blocks sit between tool results. With that layout, dropping or clearing one of them invalidates more of the cache.

Factor this in before you trim reasoning from a Messages API conversation with many tool calls. Inside the loop itself, send each response back whole, with its thinking blocks, when you return the next tool result.